The Admin role and the Billing role in a customer's Claude organization are the two roles that can approve an app for Linked billing, the Claude Platform beta feature through which a customer pays for the Claude API usage in a developer's product. Approval takes place on Claude's approval page. The person who approves can also set a spend cap for that app, and the cap is monthly.